**We figure out a lot of little things during a long coding session and then forget them. Can the CLAUDE.md Management plugin help me save that stuff, and what kinds of things does it pick up?**

It can, through its `/revise-claude-md` command, which helps you capture learnings at the end of a session. The plugin's Claude marketplace listing gives three kinds of learnings: bash commands discovered, code patterns followed, and environment quirks encountered. To use it, run the command when the session wraps up:

```
/revise-claude-md
```

The command then suggests updates to your project memory files so that those learnings are recorded.